A strategy consultant is preparing a workshop for a firm that sells financial products in many countries. She wants to show participants how a comparable company framed its problems before choosing an AI tool.

IG Group's situation, as told in Anthropic's case study, gives her that framing. The company operates in a highly regulated financial environment across multiple international markets. Its teams have to produce high-quality content in different languages, work through complex regulatory requirements and respond quickly when markets change, and its technical and strategic communications need precise, nuanced language.

IG Group adopted Claude for Work with four aims in view: an AI solution that understood financial context, better collaboration between teams, faster content production, and less dependence on external agencies. The consultant can set the challenges and the aims side by side for her group.